Priya is building a dashboard for her company's enablement team, who want to see whether each skill gets picked up in claude.ai chat, in the coding tool, in Cowork or inside Office apps. She assumed she would need one request per product.

One call to the Claude API's Get Skill Usage endpoint, part of the beta organization analytics API, covers all of them. It is available to organizations on a Claude Enterprise plan and needs an API key with the `read:analytics` scope.

```
GET /v1/organizations/analytics/skills?date=2026-03-10
```

The response holds a `data` array of `BetaAnalyticsSkillActivity` rows. Every row has a metrics object per product: `chat_metrics` for claude.ai, `claude_code_metrics` for Claude Code, `cowork_metrics` for Cowork and `office_metrics` for Office Agent. The `office_metrics` object is split further into `excel`, `outlook`, `powerpoint` and `word`, so Priya can give each Office app its own column.